**`--tool-arg` with undeclared keys, union types and empty values**

`--tool-arg` in the MCP Inspector CLI normally types each `key=value` pair by the tool's input schema. For a key that the schema doesn't declare, or one whose type is a union of several types, the CLI JSON-parses the value when it parses and sends it as text when it doesn't. Writing `key=` with nothing after the equals sign means the empty string. It is sent as `""` to a string property or an undeclared one, and it is a usage error for a property with a non-string type.

```bash
--tool-arg key=   # "" for a string or undeclared property
```